**I need a German annual report translated and its charts and tables turned into structured data. Is Claude's PDF feature suited to that, or is it text-only?**

It covers more than text. You can ask Claude about the pictures, charts, and tables in a PDF as well as its words. Your job combines three typical uses: analyzing financial reports with their charts and tables, helping with document translation, and converting document information into structured formats. Extracting key information from legal documents is another common one.

One caveat comes with this. PDF support relies on Claude's vision capabilities, its ability to interpret images, so the limitations and considerations that apply to other vision tasks apply to PDFs as well.